**What the browser use tool borrows from computer use**

Claude's browser use tool (`browser_toolset_20260801`) carries over three general agent risks from the computer use tool: latency, vision accuracy and prompt injection. It also shares that tool's guidance. The advice on optimizing performance with prompting, managing screenshot history and implementation best practices (action delays, action validation and logging) applies to browser executors, the application code that runs Claude's browser calls.